A high school robotics club's mentor built an assistant that should open with the team's GitHub repository, a wiring spreadsheet and its store of notes all in reach. His code starts the run empty and tries to attach everything afterward, and the notes store is the piece that cannot be attached this way.

In Claude Managed Agents, the optional `resources` array on session creation attaches files, GitHub repositories and memory stores to the container (the isolated compute instance where the agent's tools execute) at startup. Memory stores are session-create-only: `resources.add()` cannot add one later. The fix is to list them up front. In TypeScript, where each variable holds a resource entry:

```ts
const session = await client.beta.sessions.create({
  agent: agent.id,
  environment_id: environmentId,
  resources: [repoResource, wiringFileResource, memoryStoreResource],
});
```

If a session was started without its memory store, a new session is the way to include it.